# Troubleshooting the setup of the Claude Text to SQL notebook

These entries cover the Python notebook in the Claude Cookbook guide "Text to SQL with Claude", published September 23, 2024, which uses `claude-sonnet-5-5` to turn plain-language questions into SQL.

**A newly installed package is not picked up.** Confirm that the install line ran with all five names: `%pip install -q anthropic pandas voyageai matplotlib seaborn`. The command's output notes that you may need to restart the kernel to use updated packages. Restart it, then run the import cell again.

**The API keys still hold placeholder text.** The setup assigns two environment variables, and both ship with dummy values:

```python
os.environ["ANTHROPIC_API_KEY"] = "YOUR_ANTHROPIC_API_KEY"
os.environ["VOYAGE_API_KEY"] = "YOUR_VOYAGE_API_KEY"
```

Put your Claude API key in the first variable and your Voyage key in the second.

**The database cell prints "Database already exists. Skipping creation and population."** This message is expected behavior. The cell builds its test SQLite database only when `os.path.exists(DATABASE_PATH)` is false, and `DATABASE_PATH` is `"data/data.db"`. If no file exists at that path, the cell prints "Database does not exist. Creating and populating..." instead. It then opens `sqlite3.connect`, creates the `departments` and `employees` tables with `cursor.executescript`, and inserts rows with `cursor.executemany`. A successful build ends with "Database created and populated successfully."

**Your employee rows differ from someone else's.** Only the 10 departments are hard-coded. The 200 employees are generated at random when the database is created: names from lists of first and last names, ages from 22 to 65, salaries from 40000 to 200000, and hire dates up to 3650 days before the creation date.